**Console output of spans, from setup to close (Anthropic Java SDK)**

Console output is one way to inspect the OpenTelemetry spans of Anthropic Java SDK calls. The program builds a tracer provider whose span processor logs each span, registers that provider before the first call that should be traced, makes its calls, and finally runs `tracerProvider.close()`. The provider is built like this:

```java
var tracerProvider = SdkTracerProvider.builder()
    .addSpanProcessor(SimpleSpanProcessor.create(LoggingSpanExporter.create()))
    .build();
```

The printing comes from `LoggingSpanExporter`, wrapped in a `SimpleSpanProcessor`.